**`cmek_key_disabled` in Get Cost By Dimension**

`cmek_key_disabled` is an error code that the Claude API's beta Get Cost By Dimension endpoint (`GET /v1/organizations/analytics/cost`) can return. It comes with HTTP status 400, and the code appears in the response body as the value of `error.details.error_code`. It is not the only failure to handle: this endpoint, like any Claude API method, can also respond with the API's general HTTP errors.